**Reading the union types in the Go SDK's Managed Agents calls**

Several Claude Managed Agents parameters accept more than one shape. The Anthropic Go SDK models these as structs whose names end in `Union`, with a field starting with `Of` for each shape. Two beta calls show the pattern.

**Environments.** `client.Beta.Environments.New` takes `anthropic.BetaEnvironmentNewParams`, which nests two unions:

```go
environment, err := client.Beta.Environments.New(ctx, anthropic.BetaEnvironmentNewParams{
    Name: "my-dev-env",
    Config: anthropic.BetaEnvironmentNewParamsConfigUnion{
        OfCloud: &anthropic.BetaCloudConfigParams{
            Networking: anthropic.BetaCloudConfigParamsNetworkingUnion{
                OfLimited: &anthropic.BetaLimitedNetworkParams{
                    AllowPackageManagers: anthropic.Bool(true),
                    AllowMCPServers:      anthropic.Bool(true),
                },
            },
        },
    },
})
```

The outer union, `Config`, uses `OfCloud` to request a cloud environment. The inner one, `Networking`, belongs to `anthropic.BetaCloudConfigParams` and uses `OfLimited` to request limited networking. Both variants are pointers to structs, and the two boolean flags are wrapped in `anthropic.Bool`. After checking `err`, you can read `environment.ID`, a string shaped like `env_...`.

**Sessions.** The `Agent` field of a new session is `anthropic.BetaSessionNewParamsAgentUnion`. Two of its variants point at a stored agent:

| Variant | Value | Use |
|---|---|---|
| `OfString` | `anthropic.String(agent.ID)` | Refer to the agent by its ID |
| `OfBetaManagedAgentsAgent` | `&anthropic.BetaManagedAgentsAgentParams{...}` with `ID` and `Version` | Start the session on a specific agent version |

The by-ID form is written in one line:

```go
Agent: anthropic.BetaSessionNewParamsAgentUnion{OfString: anthropic.String(agent.ID)},
```

Check your SDK version before typing the second variant's name. Releases up to and including Go SDK 2.16.0 call that field `OfBetaManagedAgentsAgents`, in the plural, while later releases use the singular `OfBetaManagedAgentsAgent`.